**Claude Gateway on Cloud Run with Terraform: an overview**

The anthropics/claude-code GitHub repository contains a Terraform module for running Claude Gateway on Google Cloud Run, in `examples/gateway/gcp/terraform/`. It is the Terraform equivalent of the example's `../setup.sh` script and lets end-users provision and manage the gateway with `terraform apply`. Like the other Claude Gateway on Google Cloud files, it is a working example to adapt to one's own environment rather than a supported production deployment.

Its scope matches §1–7 of the GCP walkthrough, in this order: APIs, a service account and IAM, an Artifact Registry repo, a VPC with Private Services Access, a private-IP Cloud SQL instance on PostgreSQL 16, secrets, and Cloud Run with Direct VPC egress.

Five files make up the module:

| File | Purpose |
|---|---|
| `versions.tf` | Pins the google and random providers |
| `variables.tf` | Declares all inputs, with defaults matching `setup.sh`'s |
| `main.tf` | Defines the resources |
| `outputs.tf` | Exposes the service URL, OAuth redirect URI, service account and DB info |
| `terraform.tfvars.example` | Is copied to `terraform.tfvars` and edited |

The module's guard rails are tuned so that accidental deletion is hard while tearing down a greenfield deployment stays easy. Two of them concern the first items in the scope. APIs carry `disable_on_destroy = false`, so tearing down the configuration never disables an API. IAM grants use non-authoritative `_member` resources, so other bindings on the project or on secrets are never clobbered.